**Self-check quiz: two request settings on Claude Opus 5.6**

**1. A Messages API request returns the text below. What caused it?**

```text
tool_choice: type "tool" and "any" are not supported for this model.
```

The request tried to force a tool call, which Claude Opus 5.6 refuses with a 400 error. This breaks code brought from Claude Opus 5, 4.8, 4.7, 4.6, 4.5, 4.1, or Claude Sonnet 5.

**2. Can the same payload still be sent for token counting?**

No. The token counting endpoint returns the 400 error for types `any` and `tool` too.

**3. What replaces the forced call, and what is the field named in the Java, PHP, C#, and Go SDKs?**

Set type `auto`, add strict tool use or structured outputs, and state in the prompt when the tool applies. The field is `toolChoice` in Java and PHP, and `ToolChoice` in C# and Go.

**4. A live conversation needs a changed tool definition that would fail the prefix check, the API's test that the system prompt, tools, and messages before a returned thinking block are unchanged. Name the two ways forward.**

Complete the conversation on the current model with none of the migration changes, or ask the API to drop the failing blocks.

**5. Write the setting that drops them.**

```json
{
  "thinking": {
    "type": "adaptive",
    "block_binding": { "prefix_mismatch_behavior": "drop_block" }
  }
}
```

It nests in `thinking`, alongside any `display` value, and needs the header `anthropic-beta: thinking-binding-controls-2026-08-01`.

**6. Is sending it once enough?**

No. Every remaining request of the conversation carries the header and the setting.

**7. Why not leave `"drop_block"` on permanently?**

The request goes through without the reasoning those blocks held, and dropping can raise output tokens. It serves as a stopgap.